Two data engineers share the same helper agent, and its tool list contains a single misspelled name. On Omar's laptop the helper runs and hands back an empty answer. On Lin's it doesn't start, and she sees "Agent would be spawned with zero tools".

The difference is the Claude Code version. Before v2.1.208, a subagent whose `tools` entries all failed to match a usable tool was launched anyway, with no tools, and could return an empty or confusing result. From v2.1.208, Claude Code refuses the launch and names the entries that failed. Omar is on an older version, so he gets no refusal to point him at the cause. The repair is the same for both of them: correct the misspelled entry in the subagent's `tools` list so it matches a tool available to subagents.